Admin and Billing are organization roles that decide who may approve an app for Linked billing, the Claude API beta under which a customer's Claude organization pays for the app's usage. The approver must hold one of the two roles in the specific organization being linked. A second limit comes from the browser: the approval page on `auth.claude.com` uses whichever Claude account is signed in, and only that account's Claude organizations are offered.